`messages:` is the named argument of `$client->messages->create()` that carries the conversation in the Anthropic PHP SDK. Its value is an array of associative arrays, each with a `'role'` key and a `'content'` key. A basic Claude API request passes it together with two other named arguments: `model:`, for example `'claude-opus-5-6'`, and `maxTokens:`, for example `16000`.

```php
use Anthropic\Client;

$client = new Client();

$message = $client->messages->create(
    model: 'claude-opus-5-6',
    maxTokens: 16000,
    messages: [
        ['role' => 'user', 'content' => 'What is the capital of France?'],
    ],
);
```